**Does the Console forward a session link to the right workspace?**

It does not. Each Anthropic Console link to a Claude Managed Agents session names one workspace, and no URL form leaves the workspace out. Suppose a teammate shares a trace link containing `/workspaces/default/` for a session created with an API key from another workspace. Whoever opens it sees "Session not found" and stays on that page, with no redirect. To track the session down from there, the person uses the **Search workspaces** button.